**Q: I was poking around the Zoom plugin's rest-api skill and found an `examples/` folder, which seemed handy. I figured I'd just copy my Accounts endpoint paths out of there, since examples are usually the definitive thing. Fine?**

Take your paths from somewhere else. In the Zoom plugin for Claude, found in Anthropic's repository anthropics/knowledge-work-plugins, the rest-api skill's `examples/` folder is meant for orchestration patterns, and the plugin's Accounts reference says it is not the canonical source of path names. For endpoint discovery and inventory, use `references/accounts.md`, whose methods and paths are generated from the official Zoom API Hub `paths` object. So look up a Zoom Accounts API path such as `/accounts/{accountId}/settings` in the reference file, and turn to `examples/` when you want an orchestration pattern.